# Review comments on a draft Claude Enterprise rollout plan

An administrator holding the Owner role in Claude Enterprise drafted these entries in the work-along companion, the lesson-by-lesson rollout plan that Claude Academy's deployment course offers as an editable Word file or a fillable PDF.

> Governance: me. Spend: me, caps to be announced. Intake: skipped.

**On Governance.** This decision concerns customization, and it should also involve whoever owns change management and enablement, an AI Center of Excellence for instance. Add your security lead if the posture is not yours alone to set. Prepare the governance posture options and state what each asks of members.

**On Spend.** Caps and escalation need someone who can commit budget, such as a finance partner or the executive who holds the line item. Announcing caps skips a step: that person needs to see the proposed caps and the usage story behind them.

**A comparison.** At Pluto, the course's example company, the IT lead holds the Owner role, runs the identity provider and owns Structure & Identity. Governance belongs to the AI Center of Excellence lead, while the IT lead holds the settings. Spend sits with the CFO's delegate. Visibility sits with the risk lead for Payments & Trust, who answers for data risk under Pluto's financial regulation.

**On the intake.** Run it. The questionnaire asks about company shape, directory, regulated work and mandate, then flags the decisions needing extra attention and explains each flag. It lists the decisions in the sequence they have to be made, and the result can be copied into this companion.